**Q: New to hooks. What does my script actually receive when Claude Code runs it after a tool call?**

A `PostToolUse` hook gets JSON containing `tool_input`, the arguments sent to the tool, and `tool_response`, the result it returned. The exact schema of both depends on the tool. Here is the input for a `Write` call:

```json
{
  "session_id": "abc123",
  "transcript_path": "/Users/.../.claude/projects/.../00893aaf-19fa-41d2-8238-13269b9b3ca0.jsonl",
  "cwd": "/Users/...",
  "permission_mode": "default",
  "hook_event_name": "PostToolUse",
  "tool_name": "Write",
  "tool_input": {
    "file_path": "/path/to/file.txt",
    "content": "file content"
  },
  "tool_response": {
    "filePath": "/path/to/file.txt",
    "type": "create"
  },
  "tool_use_id": "toolu_01ABC123...",
  "duration_ms": 12
}
```

For a failed call, `tool_response` is the error text as a string. That matters for hooks from managed settings, which in the main conversation also run after some failed calls. For an MCP tool, the input also carries the `mcp_server` object.